Priya maintains an internal wiki and is writing a server so that an AI assistant can open individual wiki pages. Her first draft replies with only the page text, and she wants to know what a valid reply must contain.

In the Model Context Protocol (MCP), version 2026-07-28, a client fetches one resource with a `resources/read` request, and the result the server returns for it is a `ReadResourceResult`. Four fields are required:

- `resultType`, a string that tells the client how to parse the result
- `ttlMs`, a number giving a cache lifetime hint in milliseconds
- `cacheScope`, either `"public"` or `"private"`
- `contents`, the array holding the resource data

A fifth field, `_meta` (a `ResultMetaObject`), is optional, and the type permits additional keys. Priya places her page inside `contents` and adds the other three required fields beside it.